**We're turning on async tools. What has to change in our approval logic?** Today it waits for the session to go idle.

Stop depending on idle. In a Claude Managed Agents (beta) session with async tools, the `session.status_idle` event might never come, and the agent's other work can continue while a call waits for confirmation.

React to the tool-use event itself. When an `agent.tool_use`, `agent.mcp_tool_use` or `agent.custom_tool_use` event arrives with `evaluated_permission` set to `ask`, send a `user.tool_confirmation` with that event's ID in `tool_use_id`.

Drop any ordering assumption as well. A call that you allow can start while an earlier call is still waiting for its answer.